Each Friday, QA analyst Wen sends stakeholders a short clip of their streaming app's newest TV screens. She has been building the app herself and filming her monitor with her phone.

The iOS Simulator pane in Claude Code Desktop (public beta on macOS) covers the whole routine. To open an Apple TV or Apple Vision Pro simulator there, she tells Claude which simulator to use when asking it to run the app:

```text
Build the app, run it on the Apple TV simulator, and check the settings screen.
```

The pane's own controls work with these devices too. Wen can switch to an Apple TV or Apple Vision Pro simulator, save screenshots and recordings of it, and detach it. She needs Claude Desktop v18.35363.0 or later, the matching tvOS or visionOS simulator runtime, and an already created simulator.